**Q: Claude API, server-side fallback. A model gets bypassed or never gets going. Billed?**

No in both cases. Server-side fallback is the beta feature that retries a refused request on another model, and two kinds of attempt never cost anything:

* An attempt skipped by sticky routing, the behavior that skips the first model on later turns when you keep sending `fallbacks`.
* An attempt that couldn't start.

At the other end, the attempt that answered the request is always billed, at the prices of the model that ran it. Declined attempts sit between those two groups. One that declined partway through its output is billed, and one that declined before any output is billed only in the billed categories.